Suppose a member of a Claude Enterprise organization asks for a higher spend limit in claude.ai and later leaves the organization. An admin who then lists increase requests will not find that person's request, because requests from people who have stopped being members are left out. The rule applies to the list returned by `GET /v1/organizations/spend_limit_increase_requests` in the Spend Limits API, which only Claude Enterprise organizations can use.